**Q: I've written VCL for years and would like loops and macros. As I understand it, XVCL offers those and then gets turned into regular VCL. Have I got that right?**

You have. XVCL is a VCL transpiler, meaning that XVCL files are converted into VCL, and its metaprogramming features include loops, constants and macros. The Fastly Agent Toolkit, Fastly's plugin in the Claude marketplace, has a skill dedicated to XVCL among its six. An example prompt in Fastly's listing shows the direction of the conversion: "Transpile my XVCL files to VCL and test them with Falco". Falco, the tool named there, handles VCL linting, testing, simulation and formatting, and it has its own skill in the toolkit.